Your logs show Claude Opus 5 describing a tool call inside its message text, the tool was never executed, and the text is still sitting in the conversation several turns later. Check whether the Claude API request turned thinking off. With thinking disabled, Claude Opus 5 can do this, and it can also leak internal tags, `<thinking>` among them. To fix it, stop disabling thinking and lower the effort level instead. That means adaptive thinking, which you get by omitting `thinking` or sending `{"type": "adaptive"}`.